**Where to learn to build MCP servers and clients in Python**

Engineers who would like to connect Claude to external tools and services, but who want to avoid large amounts of boilerplate integration code, have a short course designed for them. In one hour, with a single quiz, it covers building both the server side and the client side of MCP from scratch using the Python SDK. Claude Academy offers it under the title "Introduction to Model Context Protocol".